**Manual (@claude review)** is a repository setting in Claude Code's Code Review, and it affects what an Owner or Claude Ship admin does when a test pull request has no **Claude Code Review** check run. In a repository set this way, a comment starts the first review:

```
@claude review
```

A repository with automatic reviews needs a different step: if the test pull request is a draft, mark it ready for review.